An administrator preparing computers for Claude Enterprise's HIPAA configuration needs to know how each one signs in to Claude Code, because only Claude Enterprise sign-ins with a direct Claude API connection are eligible. Two lines reveal the sign-in: `Login method`, which should say `Claude Enterprise account`, and `Organization`, which should name the administrator's organization. Both lines are displayed for sessions that use a claude.ai account. To see them, start Claude Code in a terminal on that computer with `claude`, type `/status`, and read the **Status** tab.